**Q: We have years of R and shell scripts plus an electronic lab notebook. I assume adopting Claude Science means rebuilding all of it and dropping our specialist tools?**

No rebuild is required. Claude Science is designed to work with what a lab has already built. It can read, run and build on existing Python, R and shell workflows. Existing tools, internal APIs, ELNs (electronic lab notebooks), internal systems and bespoke pipelines connect through connectors, skills and plugins. Your specialist tools keep their place as well: Anthropic describes Claude Science as "the workbench where specialized tools work together," and scientific tools, platforms and domain-specific open models can connect to it via plugins.